"Upgrading from research preview" is the guidance to read first if the MCP tunnel you plan to remove in Claude Enterprise is a research preview tunnel. Such a tunnel can be recognized by its page in claude.ai. The page shows a **Beta** badge, shows **Beta token**, or has no **Connect tokens** section, and any one of these signs identifies it.